Each resource of the Claude API can be reached from a shell, because Anthropic provides a tool that gives every one of them a subcommand. No API resource is left out of that mapping. A developer who knows which resource a job involves can look for the subcommand that matches it. The tool is the Anthropic CLI for Claude Platform, and the command to type is `ant`.